The Claude in Chrome side panel reads the tab the user is on with no extra setup. Some tasks need more, even though a side panel running as a Claude Cowork session runs in the cloud. The Claude Desktop app must be open and connected for tasks that need local files, tasks that need the user's computer, and tasks where Claude drives Chrome from another surface. The extension is available on paid plans.